Hassan leads demand generation at a logistics software company. He does not want his television ad shown to everyone. He wants it in front of certain businesses, and his colleague on the consumer side wants to reach past customers and people who resemble them.

Vibe.co, a self-serve streaming TV platform listed on the Claude marketplace, covers both needs. With Vibe.co connected, Claude can target a TV campaign at five kinds of audience: the advertiser's own CRM lists (contacts from its customer records), website visitors, lookalikes (people similar to an existing audience), B2B company lists, or Walmart Audiences.

For Hassan, the fit is a B2B company list. His colleague would ask for a CRM list to reach past customers and a lookalike audience to reach similar people. Each names the audience in conversation, and Claude drafts the campaign for review.